**We're deleting our Claude organization entirely. Anything left to clean up in Slack for Claude Tag?**

Yes, uninstall the Claude app from each workspace in Slack. Deleting the organization deletes all Claude Tag data for every paired workspace, and Claude stops responding. It doesn't uninstall the Slack app, however, and the app's installation credential, the token it uses to read and post in your workspace, remains until the app is uninstalled.

One exception applies if you used a self-hosted Agent Proxy: some records about it have no set expiry. Messages and files in Slack stay under your workspace's own retention settings, so delete those in Slack.